**How do I delete a file through the Claude API?**

*Q: How do I get rid of a file in the Claude API? Which URL and which HTTP method?*

A: Use the Delete File endpoint. Send an HTTP `DELETE` request to `/v1/files/{file_id}` and replace `{file_id}` with the ID of the file you want removed. On the direct Claude API, the host is `api.anthropic.com`, so a complete call looks like this:

```bash
curl https://api.anthropic.com/v1/files/$FILE_ID \
    -X DELETE \
    -H 'anthropic-version: 2026-10-21' \
    -H "Authorization: Bearer $ANTHROPIC_API_KEY"
```

The `DELETE` method tells the API to delete, and the last segment of the path tells it which file. A successful call responds with a `DeletedFile` object that carries the ID of the deleted file.